**Could someone sketch what a fully built-out Agent Skill looks like on disk, and when Claude touches each file?**

A complete PDF Skill in a `pdf/` directory might hold these:

- `SKILL.md`: the main instructions, loaded when the Skill is triggered
- `FORMS.md`: a form-filling guide, loaded as needed
- `reference.md`: an API reference, loaded as needed
- `examples.md`: usage examples, loaded as needed
- `scripts/analyze_form.py`: a utility script that is run, not loaded
- `scripts/fill_form.py`: fills forms
- `scripts/validate.py`: performs validation

This layout is an example, not a requirement, since a basic Skill starts with `SKILL.md` alone. The extra Markdown files are referenced from `SKILL.md` so that Claude can find them.